Midway through moving a customer to a new Cloud Storage bucket, Ravi is asked which bucket the US region relies on right now, the old one or the new one.

For Claude on Google Cloud's Agent Platform, the Claude API's Google-managed data controls answer with `effective_bucket`, found in each region's entry under `storage.status`. It names the bucket that the region applies now through two strings: `bucket_name`, its Cloud Storage name, and `project_number`, the decimal number of the Google Cloud project that holds it.

```json
"effective_bucket": { "bucket_name": "example-old-bucket", "project_number": "123456789012" }
```

While a replacement bucket is `pending` or `failed`, the field shows the previous bucket. It is `null` when the region applies no bucket. Ravi calls `GET /v1/user_profiles/{user_profile_id}/providers/google/data_controls` with the required beta header, `anthropic-beta: google-managed-data-controls-2026-09-01`.